"Keep up with meetings all day" is a use case for product teams on Anthropic's Claude product overview page, where it is tagged 8:00 AM and Product. As Anthropic describes it, Claude reads each meeting transcript and pulls the action items and their owners into one list. It posts that list for the team in Slack, then follows up on items that are still open before the next meeting on Google Calendar. The accompanying demo is labeled "Opus High."